A founder is preparing slides on rival payments companies for a board meeting. In earlier decks, a long headline ran off the slide, a chart sat on top of a caption, and the last bullet was cut off at the bottom of its box.

Those three faults match the layout checks in the competitive-analysis skill, which ships in the Market Researcher plugin of Anthropic's financial-services GitHub repository. Layout is one of four categories in the quality checklist that Claude is to run before finishing a competitive landscape deck. Claude is told to confirm that titles fit without overflow, that no elements overlap, and that all text stays within its containers with no clipping. The skill also lists fitting titles and non-overlapping elements among its "Always" standards rather than its case-by-case ones.